# Design note: a tool-using assistant on Amazon Bedrock

**Goal.** The assistant calls tools through the Messages API and uses adaptive thinking, the mode in which Claude decides on each request whether to reason and for how long.

**Platform choice.** Two Bedrock routes carry adaptive thinking through the Messages API.

Amazon Bedrock supports it on Claude Fable 5.1, Mythos 5.1, Fable 5, Mythos 5, Opus 5.5, Opus 5, Opus 4.8, Opus 4.7, Sonnet 5.5, Sonnet 5, and Haiku 5.5.

Amazon Bedrock (bedrock-runtime) supports it on Claude Fable 5.2, Mythos 5.2, Fable 5.1, Mythos 5.1, Fable 5, Opus 5.6, Opus 5.5, Opus 5, Opus 4.8, Opus 4.7, Opus 4.6, Sonnet 5.6, Sonnet 5.5, Sonnet 5, Sonnet 4.6, and Haiku 5.5.

We want Claude Sonnet 5.6, which appears only in the second list, so we use bedrock-runtime. Claude Sonnet 5.5 would be supported on either route.

**Tool calls.** We don't force a call on steps that need reasoning first. A `tool_choice` that forces a call yields a response that starts with the call and holds no thinking. Some Claude models also reject forced tool use, so we will check for that before changing models.

**Response handling.** In a tool loop, Claude can think before the first call, after any result, or not at all. The parser therefore accepts responses with and without thinking blocks.